# Worked Example: Reviewing a Host Flow Against the Zoom Plugin's iOS Pattern

Suppose a developer proposes this design for an iOS app that starts Zoom meetings as the host:

- The SDK secret ships inside the app bundle so that the app can produce its own signature.
- The app calls the start path.
- Host controls appear immediately afterward, with no further check.

The design can be measured against the iOS Join/Start Pattern, an example in the Meeting SDK skill of the Zoom plugin for Claude, found in the anthropics/knowledge-work-plugins GitHub repository under `partner-built/zoom-plugin`.

**First problem: the secret.** One of the pattern's guardrails reads "Do not put SDK secret in iOS app bundle." The signature comes from the backend, and this is true of the attendee join flow as well as the host start flow.

**Second problem: the missing credentials step.** In the pattern's host flow, the backend provides two items before anything starts. One is the host's `ZAK`, the host token. The other is a role-aware signature, meaning one that reflects the user's role. The app then calls the start path with the host token.

**Third problem: unchecked controls.** After the start call, the pattern has the app validate host-only feature permissions before it shows controls. The proposal skips that validation.

The corrected design has three steps and keeps the SDK secret out of the bundle:

1. The backend provides the host `ZAK` and a role-aware signature.
2. The app calls the start path with the host token.
3. The app validates host-only feature permissions and then shows the controls.